**I maintain a generator that reads the MCP spec and emits types and reference docs. Everyone says SEP-1319 is non-breaking, so I can ignore it, right?**

Not in your case. The non-breaking label describes existing client and server implementations, whose JSON messages on the wire stay the same. SEP-1319, the Model Context Protocol proposal created on 2025-08-08, names tools that parse the specification to generate code or documentation among those primarily affected.

Your generator's input is the thing that was restructured. Where `CallToolRequest` once spelled out its `params` inline, it now references a top-level schema:

```ts
export interface CallToolRequest extends Request {
  method: "tools/call";
  params: CallToolRequestParams;
}
```

The principle covers all structures used as `params` or `result` for RPC methods. Since the SEP is Final and historical, use the current specification for authoritative definitions.